**Q: I'm new to this, so bear with me. If I hook Vuetify MCP up to my assistant, what can it actually look up? And does it only work with Claude?**

Vuetify MCP is not limited to Claude. It serves Claude, Cursor, Grok and other Model Context Protocol (MCP) clients, and it gives each of them live, queryable access to the following Vuetify material:

- component and directive APIs for Vuetify 3 and 4
- installation guides and feature guides
- FAQs and release notes
- guidance for upgrading from v3 to v4
- the composable and component surface of Vuetify0, the headless variant

The listing describes the access as live and recommends it when an agent needs current Vuetify APIs instead of training-cutoff guesses.